**"Can view" and "Can edit" permissions in shared Claude projects**

"Can view" and "Can edit" are two of the three permission levels in a shared Claude project, the third being the project creator. "Can view" members can see project contents, access the project's knowledge and chat, but they cannot make changes. "Can edit" members can modify instructions, update knowledge, manage members and actively contribute. Project sharing is available on Claude for Work plans (Team and Enterprise).